The Nimble connector for Claude, a web search and extraction product in the Claude marketplace, has nine agent tools. They are `nimble_agents_list`, `nimble_agents_get`, `nimble_agents_run`, `nimble_agent_run_async`, `nimble_agents_status`, `nimble_agents_generate`, `nimble_agents_publish`, `nimble_agents_update_from_agent` and `nimble_agents_update_session`. Eight of the names begin with the plural `nimble_agents_`, while `nimble_agent_run_async` uses the singular form. Together they account for half of Nimble's 18 tools.